An admin who turns on a new app integration for Claude Cowork should expect it to reach many people simultaneously: every user on a built-in role receives it, and so does every user whose custom role permits it. Announcements therefore need to be planned around that moment. The control behind this behavior is connector access, which is switched on or off for the whole organization first and then refined for individual groups by way of custom roles.